**Does `vault_credential.archived` mean someone archived that specific credential by hand?**

Not necessarily. In Claude Managed Agents (beta), that webhook event has two causes: the credential was archived directly, or the vault containing it was archived. Archiving a vault emits `vault.archived` and also one `vault_credential.archived` event for every underlying credential. A vault with three credentials therefore produces one vault event and three credential events.

Deletion mirrors this. Deleting a vault emits `vault.deleted` along with a `vault_credential.deleted` event per credential, and `vault_credential.deleted` fires as well when you delete a single credential directly. A handler that listens to the credential-level events will hear about both routes, so write it to expect either one.